**Getting evidence-based answers to health and exercise questions**

A question about medicine or exercise is better answered from evidence than from whatever blog a search turns up. With the Claude API's built-in web search tool, a developer can steer Claude to authoritative material by limiting it to a domain such as nih.gov, where PubMed and its biomedical literature citations are found. In Python:

```python
web_search_schema = {"type": "web_search_20250305", "name": "web_search", "max_uses": 5, "allowed_domains": ["nih.gov"]}
```

That domain restriction is the job of the `allowed_domains` field, which suits any case where dependable sources matter.